**Data standards in the protocol: what to list, and which FDA guidance applies?**

Section 10.1.9.1 of the NIH/FDA clinical trial protocol template, used by the clinical-trial-protocol skill in Anthropic's anthropics/healthcare repository, asks for a list of the planned data standards, formats and terminologies, with their versions, used for the collection, tabulation and analysis of study data. It points authors to three FDA documents:

- The Guidance for Industry "Providing Regulatory Submissions in Electronic Format — Standardized Study Data"
- The Study Data Technical Conformance Guide
- The Guidance for Industry "Providing Regulatory Submissions in Electronic Format - Human Pharmaceutical Product Applications and Related Submissions Using the eCTD Specifications"